**One product, two kinds of request**

Consider a developer tool that both tags incoming tickets and runs a coding agent. Tagging is simple and speed matters, so it gains from the setting that can significantly reduce response time and cost. The agent performs agentic coding and complex reasoning, work that benefits when Claude spends more tokens. The two features should not share one level by habit. On an effort-capable model such as Claude Opus 5.6, the tagging calls suit `low` and the agent calls suit a higher value of the Claude API's `effort` parameter.